A lab's data-cleaning toolkit asks Claude for README files, then scrapes the text out of the chat reply with a regular expression and guesses where to save it. The Claude API's text editor tool (`str_replace_based_edit_tool`) removes the guessing with its `create` command, through which Claude makes a new file with specified content.

Three parameters describe the file. `command` must be `create`, `path` says where the new file belongs, and `file_text` carries the content to write.

```json
{
  "type": "tool_use",
  "id": "toolu_01A09q90qw90lq917835lq9",
  "name": "str_replace_based_edit_tool",
  "input": {
    "command": "create",
    "path": "README.md",
    "file_text": "# Cleaning scripts\n\nRun dedupe.py first.\n"
  }
}
```

The tool is client-side, so the toolkit writes `file_text` to `path` itself. The same command serves other new files, such as a unit test file named `test_primes.py`.